**Token lifetime and database settings for the Claude apps gateway**

The Claude apps gateway mints its own bearer tokens, and an operator who wants to set their secret or how long they last does so under `session` in `gateway.yaml`. Device grants and rate-limit counters are kept in PostgreSQL, and the settings for that database go under `store`. Both are mandatory, alongside `listen`, `oidc` and `upstreams`, in every gateway configuration file.